The initiating-coverage skill in Anthropic's financial-services repository tells Claude to deliver exactly one file for each of its first two tasks, with no completion summaries and no extra documents. The file name patterns are:

```
[Company]_Research_Document_[Date].md
[Company]_Financial_Model_[Date].xlsx
```

The first belongs to Task 1 (Company Research) and the second to Task 2 (Financial Modeling). The skill also forbids shortcuts in those files: Claude is told not to produce abbreviated or simplified versions and not to skip required sections or tabs.